**Q: I'm trimming the Bedrock config for our self-hosted Claude Managed Agents server to the minimum. Can both the Region and the model-listing lines go?**

Both can go, as long as their defaults suit you. With the `bedrock` provider, `inference.region` (`CMA_INFERENCE__REGION`) is optional. When it is absent, the server uses the AWS Region that the AWS SDK's default chain finds, so set it if you want a specific Region regardless of that chain. The `vertex` provider is different, because it requires the setting.

`inference.list_models` (`CMA_INFERENCE__LIST_MODELS`) is a `bedrock`-only setting that defaults to `true`. Removing the line leaves the server reading Amazon Bedrock's lists of Claude models. With those lists, agents can use a model that came out after your server's release.